# The `/commit-push-pr` Command in the Commit Commands Plugin

Anthropic's GitHub repository anthropics/claude-plugins-official contains a plugin called Commit Commands, kept in the `commit-commands` directory. According to its README, the plugin automates common git operations so that a developer can run one slash command in place of several git commands. A slash command is an instruction invoked by typing its name after a slash, and one of this plugin's commands is `/commit-push-pr`. Its definition is the Markdown file `plugins/commit-commands/commands/commit-push-pr.md`, which describes it in one line: "Commit, push, and open a PR".

## The four steps

The command asks Claude to look at the current changes in the repository and act on them in four steps. First, Claude is to create a new branch, but only if the repository is currently on main. Second, it is to make a single commit with an appropriate message. Third, it is to push the branch to origin. Fourth, it is to open a pull request, and the file names the tool for that job: `gh pr create`.

## The single-message rule

A fifth numbered item in the file governs how the four steps are delivered. It reads:

```
You have the capability to call multiple tools in a single response. You MUST do all of the above in a single message. Do not use any other tools or do anything else. Do not send any other text or messages besides these tool calls.
```

Under this instruction, the branch, the commit, the push and the pull request all belong in one message made up of tool calls. Extra tools, extra actions and accompanying commentary are each ruled out by the command's wording.